To produce a digest on a schedule, anthropics/commerce-agents reuses its reference merchant agent, the agent built for operators of a store, property, subscriber base or venue. The scheduled job runs that agent for a single headless turn. The code for it is in the `merchant-agent/managed-agents/scheduled-digest/` directory, in the script `run_morning_digest.py`.